Whenever Claude Sonnet 5.6 declines a request, the developer of a code review bot copies the prompt out of the logs and reruns it by hand on an older model. Claude Platform offers two places to automate that retry.

The first is the server. Server-side fallback, in beta on the platforms that support it, retries a refused request on another model. To use the default fallback, where the refusal category selects the model, the Messages API request needs two additions: `fallbacks: "default"` and the beta header `server-side-fallback-2026-07-01`.

The second is the client. The bot can use the SDK middleware, or run its own retry after it sees `stop_reason: "refusal"`.

If the bot runs on a supporting platform and beta features are acceptable, the server route replaces the manual rerun with a parameter and a header, for the categories that have a fallback model.